During a month-end close, an accountant named Felipe notices that the reusable instructions Claude Tag follows for reconciliation reports mention an outdated step. He writes in the Slack thread, "Fix that step and save it so everyone gets the new version."

Those instructions are a skill, meaning reusable directions for working with a tool or following a process. Claude Tag can't publish a new skill version from inside a thread. That update happens in admin settings.

Felipe sends the correction to whoever administers Claude Tag for his organization, and that person makes the update in admin settings. Asking Claude again in the thread, or in another channel's thread, won't publish the new version.